Deleting a directory and changing ownership solve different memory store mount problems on the host of a self-hosted Claude Managed Agents (beta) worker, so read the log before choosing. Removal is for a leftover from a killed worker; it discards edits that never synced, and it matches the line `something already exists at the memory store's path`. Giving the worker user write access to `/mnt/memory` is for a permissions problem, which shows up as `cannot create the memory store's folder`.